# Decision Guide: Questions to Settle Before Connecting Claude to SuperBooks

SuperBooks is bookkeeping software, and its connector lets Claude work on the books from a user's own account. Four questions help a small team decide how to set up that access. The answers follow the SuperBooks listing in the Claude marketplace.

**Which permissions should be granted?** The listing says that each connection runs through OAuth with per-scope consent. A scope is an area of permission that the user agrees to. The choice determines what Claude has available, because a tool whose scope was not granted is never offered. A team that wants Claude to do less can grant fewer scopes.

**What will Claude be given?** The connector serves Claude two tools:

- `search_tools`
- `execute_typescript`

Claude reaches the SuperBooks bookkeeping operations through these two, so the short tool list does not indicate a short list of operations.

**Who decides when an invoice goes out?** The user decides. Claude can draft a new invoice through the connector, but the listing says that it is never sent until the user says so. Drafting and sending are separate steps, and a team can have drafts prepared without having approved their delivery.

**How much activity can a credential generate, and how is it stopped?** SuperBooks rate-limits credentials to 120 calls a minute. If a team later decides to end the access, the credential can be revoked from Settings > Developer, and the revocation is instant.